`create(...)`, `retrieve(id)` and `list()` are the methods of the `client.userProfiles()` service in the Anthropic Java SDK. The profile id that the service returns is what connects a Claude API request to a user profile. It is set on the non-beta `MessageCreateParams`:

```java
.userProfileId(id)
```

User profiles are a non-beta feature, so the request is sent with `client.messages()`.